**Gusto `list_payrolls`**

`list_payrolls` is the Gusto tool for listing payrolls. Called with no parameters, it covers pay periods ending in the past six months up to today, according to the connector notes in Anthropic's small-business plugin. A current period that has not yet ended is therefore missing. To find the run to stage, the notes say to filter as shown below, set `end_date` up to three months ahead, and choose the item whose `check_date` is nearest:

```
processing_statuses: unprocessed
```